The README for Anthropic's Small Business plugin for Claude lists two safeguards about data. Under "No invented numbers", it says a figure that can't be read is reported as unreadable and never guessed. Under "Your data stays yours", it says skills read what they need for the run and write only what the user approves.